**Question:** So, funny thing: back in March I updated Claude Code, my model was suddenly Sonnet 4.6 instead of 4.5, and the `/resume` list showed different text for my sessions. Did I break something?

**Answer:** Nothing broke; both were deliberate changes in Claude Code 2.1.69, released March 5, 2026. Users of Sonnet 4.5 on the Pro, Max and Team Premium plans were automatically migrated to Sonnet 4.6.

The `/resume` picker was changed to show a session's most recent prompt, where it had previously shown the first one. That switch also resolved some titles that had appeared as `(session)`.